A photo-editing assistant on Claude Opus 5.6 sends dozens of filter tools with each request, most of them loaded only on demand. The team wants to fix a typo in a rarely used vignette tool, but holds every such fix until all open sessions end.

The caution comes from the Claude API's prefix check: a thinking block becomes invalid when `system`, `tools` or an earlier message changes after Claude produced it. Deferred tools have an exception. A tool with `defer_loading: true` that nothing has referred to doesn't count, because it isn't in Claude's context until something refers to it.

In sessions where nothing has referred to the vignette tool, the typo fix doesn't fail the check. The exception ends once something refers to the tool, so those sessions should keep the original definition. On Claude Opus 5.6, a failed check returns a 400 error when `prefix_mismatch_behavior` is unset.